# Welcome note for a developer joining a Claude Opus 5.6 project

Our agents run on Claude Opus 5.6, so here is what you need before your first pull request.

We picked it because it is the model to start with for most workloads on Claude Platform. Anthropic built it for long-running agentic coding and knowledge work and released it on December 21, 2026. Its status is Active (latest), and retirement will come no sooner than December 21, 2027.

Its typical jobs are autonomous coding agents that work for several hours, large-scale refactoring, complex systems engineering, vision-heavy workflows and computer use. You can send it text and images, and what comes back is text only.

Thinking is always on. Claude Opus 5.6 uses adaptive thinking, which means the model chooses how much to think, and you steer that depth with the effort parameter. On the Claude API, effort defaults to `medium`. If you have seen `budget_tokens` in older code, that is extended thinking, the manual mode of earlier models.

One account-level rule can block a request: the model requires 30-day data retention, unless the organization is eligible to use it with zero data retention. A Claude API request that misses this requirement gets a 400 error. Anyone on zero data retention or a cloud platform should read the model-specific data retention requirements first.

To get a feel for the model, give the `/claude-api` command a plain-language instruction:

```text
/claude-api build a small app that uses claude-opus-5-6
```

The same command can revise prompts while leaving the decisions to you:

```text
/claude-api update this project’s prompts for claude-opus-5-6. Only fix behavior that I confirm.
```